**Q: Halfway through migrating from Claude Haiku 5.5 to Claude Sonnet 5.6, I rewrote our system prompt and two tool definitions. Can I push that to conversations already in progress?**

A: Apply it in new conversations instead. For migrations from Claude Haiku 5.5 or Claude Sonnet 5.5, any step that changes your system prompt or tools belongs in conversations that start after the change.

There is a related rule for every starting model. If your Messages API code sends thinking blocks (the model's thinking from earlier responses) back to Claude Sonnet 5.6, three things must stay unchanged: the earlier turns, the system prompt, and the tools. So leave running conversations as they are, and give the rewritten prompt and tool definitions to fresh ones.